**Where survey answers go when Claude Code is signed in to a gateway**

A developer who rates Claude Code in a survey while signed in to Claude apps gateway sends no rating to Anthropic, because the CLI shuts off that upload along with the analytics streams. Agreeing to share a transcript doesn't trigger an upload either. Selecting Yes on the survey's transcript-share prompt saves a file on the developer's own machine, under `~/.claude/feedback-bundles/`.